A freelance game developer on a Pro subscription updated Claude Code and noticed that sessions on Sonnet 4.6 now started at a higher effort setting, though he had changed nothing. He wondered whether his configuration had been altered.

The change came from the release. Claude Code 2.1.117 changed the default effort for Pro and Max subscribers on Opus 4.6 and Sonnet 4.6 from `medium` to `high`. Effort is the level that tunes speed against intelligence, and it is set with the `/effort` command. The new default applied to those two plans and those two models.

To return to the earlier level, he runs `/effort` without arguments, which opens an interactive slider, moves to `medium` with the arrow keys, and presses Enter to confirm.